**Editor's corrections to an internal wiki entry on Claude Opus 4.8**

A developer drafted the three sentences below for a team wiki. Each one is quoted with the editor's note and a replacement.

*Draft: "The safety testing of Claude Opus 4.8 is written up in its system prompt."*

This names the wrong document. Safety evaluations for Claude Opus 4.8 are in the system card. Replace with: "To review how Claude Opus 4.8 was evaluated for safety, read its system card at https://www.anthropic.com/claude-opus-4-8-system-card."

*Draft: "The system card contains only evaluations, and it lives with the other pages on platform.claude.com."*

Both halves need changing. The Claude Opus 4.8 card also sets down the deployment decisions for the model, so "only" undersells it. The location is wrong as well, as the link above shows: the card is published on www.anthropic.com and is outside the platform.claude.com documentation. Replace with: "The system card, hosted on www.anthropic.com, covers safety evaluations and deployment decisions."

*Draft: "Anthropic publishes the Claude Opus 4.8 system prompt somewhere in its release notes."*

The statement is true but leaves out the scope and the link. The published prompt is the one that Claude Opus 4.8 uses on claude.ai and in the Claude apps, and readers should be told so. It appears in the system prompts release notes, where the anchor `#claude-opus-4-8` selects this model's entry. Replace with: "The system prompt that Claude Opus 4.8 uses on claude.ai and the Claude apps is at https://platform.claude.com/docs/en/release-notes/system-prompts/overview#claude-opus-4-8."